**One request that produces the interview questions**

Once Deepgram has transcribed the audio, a single request to Claude yields the questions. That request selects the model `claude-opus-5-5`, sets `max_tokens` to 1000, includes a system prompt with the question-writing instructions, and attaches the transcript as a user message. In the April 10, 2024 Claude Cookbook notebook on Deepgram and interview preparation, the Anthropic Python SDK method that sends it is `client.messages.create`.

```python
client = anthropic.Anthropic()
formatted_messages = [{"role": "user", "content": message_text}]

response = client.messages.create(
    model="claude-opus-5-5",
    max_tokens=1000,
    system="...",  # instructions for writing the questions
    messages=formatted_messages,
)
```